"The questions are good, but the scoring is whoever glances at it," admits the owner of a beekeeping advice app built on Claude, describing the team's existing tests.

That setup is an existing eval, and its cases, runner and grader get audited against a health checklist before anyone decides how much to reuse. Three outcomes are possible:

- The audit and the owner both trust it: it becomes the starting point, grading included.
- Trust is partial, with fine inputs and unreliable grading: the inputs stay and the grading is rebuilt.
- It isn't trusted: it counts as one source among several.

If the audit agrees with the owner, the beekeeping app falls in the middle case. Whatever the outcome, it remains worth asking where realistic inputs could come from, starting with production logs, then bug reports, hand-written examples and synthesized cases.